An organization that hasn't set `otlpEndpoint` can switch telemetry variables off for Claude Desktop Code sessions from the Enterprise Admin Console. This works in Claude Desktop 20.24353.0 or later, leaves out SSH and WSL sessions, and gives way when the computer's managed settings define that same variable. The variables it covers are the `OTEL_LOG_` ones and `CLAUDE_CODE_ENABLE_TELEMETRY`, each given the value `0` in the Claude Code JSON:

```json
"env": {"CLAUDE_CODE_ENABLE_TELEMETRY": "0"}
```